Zoho Solo is a listing in the Claude marketplace for the Zoho Solo MCP Server, which also goes by the name Zoho Solo MCP connector. According to its listing, the server lets AI assistants manage day-to-day business operations using natural language. The listing carries an "Add to Claude" link, through which the connector can be added to Claude.